Creating a breakout room and placing a user in it takes two navigation steps in the Zoom Windows Meeting SDK, as described by the Zoom plugin in the knowledge-work-plugins repository from Anthropic. The app first asks the meeting service for the breakout room controller, then asks that controller for its creator helper, which makes this a Level 3 operation. A non-host does not receive a valid helper, so the code tests the pointer first. That helper is `IBOCreator`, and its methods are `CreateBreakoutRoom` and `AssignUserToBO`.

```cpp
IMeetingBOController* boCtrl = meetingService->GetMeetingBOController();
IBOCreator* creator = boCtrl->GetBOCreatorHelper();
if (creator) {
    // Only hosts get a valid creator
    creator->CreateBreakoutRoom(L"Room 1");
    creator->AssignUserToBO(strUserID, strBOID);
}
```